**Briefing: the webinar "Enterprise Transformation with Claude on AWS: Paths to Production"**

Anthropic offers an on-demand webinar titled "Enterprise Transformation with Claude on AWS: Paths to Production". It starts from the position that running Claude on Amazon Web Services (AWS) has no single path. According to the webinar, three things shape what a company builds: what its compliance team needs, what its engineers are already using, and how many people across the company need access.

*Routes presented.* The webinar walks through four ways to get Claude running on AWS:

1. Building on Claude Platform on AWS.
2. Building on Claude on Amazon Bedrock.
3. Rolling out Claude Enterprise in AWS Marketplace.
4. Deploying Claude Desktop on Amazon Bedrock.

*Topics promised.* Viewers are told that they will learn which path fits which workload, and why most enterprises end up running more than one. The claim that most enterprises use several paths is the webinar's own. The session also shows what Claude Code looks like live on each path. A third topic is customer experience: how real customers chose, what they were solving, and what shipped.

*Speakers.* Two of the three featured speakers come from Anthropic: Jamal Arif and Scott Munson, each a Member of Technical Staff. The third is Ayan Ray, Worldwide Tech Lead for Anthropic Partnership at AWS.